**Q: If Zoom returns 201 on my create-user call, the account is ready and I can go straight to booking a meeting for it, correct?**

Not necessarily. The Zoom plugin's "User and Meeting Creation Chain" guide, in the anthropics/knowledge-work-plugins GitHub repository, lists "201 but pending" among its common errors: the request can return 201 while the user is still pending, because the user needs to activate. It offers two solutions. You can create the user with the `autoCreate` action, which produces a pre-activated user, or you can wait for activation before continuing. For waiting, the guide shows polling `GET /users/{userId}` until the status is "active", and listening for the `user.activated` webhook.